**Q: Has Anthropic written anything about how it uses an AI agent for data questions inside its own Slack?**

Yes. On August 13, 2026, Anthropic published "Self-service data analytics in Slack: how Anthropic deploys Claude Tag for ad-hoc questions," written by Clement Peng and Lily Zhao. Claude Tag, in public beta at the time, is the foundation for the company's data analytics agent in Slack. The article lays out the five most important learnings that Anthropic's data team gathered over the preceding year of deploying such an agent, and it covers how to think about distribution, permissions, freshness and observability. The authors chose not to repeat their earlier recommendations on accuracy, which they said still applied.